Marco builds tooling for a freight company that starts an agent session for each delayed shipment. To remember which shipment and depot a session belongs to, he has been squeezing both codes into the session's title. Claude Managed Agents on Amazon Bedrock has a proper place for such labels: the optional `metadata` parameter of the beta Create Session request, `POST /anthropic/v1/sessions`. It attaches arbitrary key-value pairs to the session, and the values are strings. One session can carry at most 16 pairs, each key can be up to 64 characters long, and each value up to 512 characters. Marco moves the codes there and keeps `title` for a human-readable name.

```json
{
  "agent": "<agent ID>",
  "environment_id": "<sandbox ARN>",
  "title": "Delayed shipment review",
  "metadata": {
    "shipment": "SH-20931",
    "depot": "rotterdam"
  }
}
```